To let the Claude Platform on AWS gateway obtain a principal's web identity token without granting that ability for other calls, attach a condition to the custom policy statement that allows `sts:GetWebIdentityToken` on `"Resource": "*"`:

```json
"Condition": {
  "ForAnyValue:StringEquals": {
    "sts:IdentityTokenAudience": ["https://api.anthropic.com", "https://platform.claude.com"]
  },
  "StringEquals": {
    "aws:CalledViaLast": "aws-external-anthropic.amazonaws.com"
  }
}
```

The key `aws:CalledViaLast` limits the grant to calls the gateway makes, and `sts:IdentityTokenAudience` requires one of Anthropic's two audiences. This mirrors what the AWS managed policies `AnthropicReadOnlyAccess`, `AnthropicLimitedAccess`, and `AnthropicFullAccess` do.